**Q: So my eval loop on our Claude app produced a diff with a bunch of edits, and my reviewer is nervous about taking all of them. How can I make it easy to accept some and skip others?**

List every change currently applied to the codebase, give each its one-sentence "why," and tag it. In an eval hill-climb (rounds of change-and-re-run against a fixed eval), each round's `change.md` file records that reason, so copy it from there. The two tags are:

- `[REQUIRED]`: the change fixes something broken, such as a parameter that errors on the target model.
- `[TUNE]`: the change is a judgment call that improved the score, but someone could reasonably decline it.

With those labels, your reviewer can accept the diff selectively, seeing at a glance which edits repair breakage and which are optional tuning.